# Lab Exercise: Observing Which Model and Speed Served a Claude Request

**Aim.** Learn what a response reveals after client-side fallback, where the Anthropic Python SDK's middleware resends a refused request to a second model.

**Setup.**

```python
from anthropic import Anthropic, BetaRefusalFallbackMiddleware

entry = {"model": "claude-opus-4-8", "speed": None}
client = Anthropic(middleware=[BetaRefusalFallbackMiddleware([entry])])

response = client.beta.messages.create(
    model="claude-opus-5-5",
    max_tokens=1024,
    speed="fast",
    messages=[{"role": "user", "content": "What makes a hash function secure?"}],
)
print(response.model, response.usage.speed)
```

**Step 1: the model.** `response.model` names whichever model served the call. After a refusal from Claude Opus 5.5, the request goes to Claude Opus 4.8, and it goes at standard speed because `None` drops `speed` from the retry.

**Step 2: the speed.** `usage.speed` reports the speed that ran. Write down its limit before relying on it: during streaming it retains the value set by the first event, and no field exposes the speed of a fallback model that steps in afterward.

**Step 3: translate the entry.** Rewrite `entry` for two other SDKs. TypeScript takes `{ model, speed: null }` and Ruby takes `{model: model, speed: nil}`. Like Python's `None`, each is the language's ordinary null value.

**Step 4: remove the middleware on paper.** Suppose you handle the refusal with your own retry. Under what condition may the second request keep `speed`? Only when you have fast mode on the fallback model, and then the request must also include whatever beta fast mode needs. Otherwise delete the field and run at standard speed.